**Hi! My indexing job reports after each stage, and two stage reports were queued by the time I could send anything. How should I package them, and which `status` wins?**

Merge them into one `tool_result` block, since a message on the Messages API holds one result per call. With async tools, the outputs you send after the first `"running"` answer are late results. A merged block takes the `status` of the newest output, and text outputs are joined with a line break. Both of your stages left the job running:

```json
{
  "type": "tool_result",
  "tool_use_id": "toolu_01",
  "content": "Job 5: stage 1 indexed.\nJob 5: stage 2 indexed, still running.",
  "status": "running"
}
```

One exception applies: never join a late output to the call's first running result. Merging is only for late outputs with each other.